Ingrid runs developer tooling at a manufacturer. Her team curates a set of Claude Code add-ons, yet engineers keep installing others from wherever they find them. So far her only control is a reminder in the onboarding notes.

Claude Code managed settings control plugins as well as skills. The setting `strictKnownMarketplaces` limits which marketplaces people can add and install plugins from. Ingrid lists the allowed ones in this shape, substituting her company's own repository and address:

```json
"strictKnownMarketplaces": [
  {
    "source": "github",
    "repo": "acme-corp/approved-plugins"
  },
  {
    "source": "url",
    "url": "https://plugins.example.com/marketplace.json"
  }
]
```

The first entry names a GitHub repository, and the second points to a marketplace by URL. One warning applies if she copies a list from elsewhere: an `npm` entry matches nothing, which is why this example uses a `url` entry instead.